**cURL 8.9.0 and Claude model IDs on Amazon Bedrock**

cURL 8.9.0 or later is the version to use when you call Claude on Amazon Bedrock's `bedrock-runtime` endpoint with `--aws-sigv4` (cURL's AWS SigV4 request signing) and the model ID contains a colon. These versions sign such a path correctly. The model ID is part of the URL path `/model/{model-id}/invoke`, so a colon in the ID ends up in the signed path. Claude Haiku 4.5 is one such case, with the base ID `anthropic.claude-haiku-4-5-20251001-v1:0`.